# Worked Example: Reading a SCIM Sync Preview in Claude Enterprise

Priya administers a Claude Enterprise organization that gets its members and groups from an identity provider (IdP) through SCIM provisioning. She is enabling group mappings, which assign roles according to IdP groups. She maps the engineering and design groups to roles and saves.

**What appears.** The admin console opens a preview automatically, as it does whenever an admin saves a mapping change or resyncs manually. Nothing has applied yet. The preview counts the members that the sync will add, remove or modify, and it states how recent the directory data is. Priya's preview lists far more removals than the few people who recently left, and it carries a warning. That warning shows when a sync would remove an unusually large share of members, and it exists to catch a misconfigured mapping before people who should keep access lose it.

**What she does.** The warning calls for stopping and confirming that the change is intentional. This one isn't, so Priya cancels the sync and checks the IdP directory and her group mappings.

**What she finds.** The sales group has no role mapping. Any member not included in a role group mapping is removed from the organization, which explains the count. Had she enabled seat tier mapping, members outside every seat tier group mapping would have been removed too. She finishes assigning all groups before saving again.

**One more check.** Her company has a sandbox organization with SCIM provisioning under the same parent organization. Resyncing one such organization triggers resyncing in the others, sandboxes included, so she expects the sandbox to resync as well.